**`telemetry_destinations()`: create, retrieve, update, list and delete (Anthropic Rust SDK, beta)**

`client.beta().organization().telemetry_destinations()` manages an organization's telemetry destinations in the Anthropic Rust SDK. Three of its beta methods return `BetaTelemetryDestination`: `create(TelemetryDestinationCreateParams)` via `POST /v1/organizations/telemetry_destinations`, `retrieve(TelemetryDestinationRetrieveParams)` via `GET /v1/organizations/telemetry_destinations/{destination_id}`, and `update(TelemetryDestinationUpdateParams)` via `POST` on that same path. `list(TelemetryDestinationListParams)` calls `GET /v1/organizations/telemetry_destinations` and returns `Page<BetaTelemetryDestination>`. `delete(TelemetryDestinationDeleteParams)` calls `DELETE /v1/organizations/telemetry_destinations/{destination_id}` and returns `BetaDeletedTelemetryDestination`.

```rust
// params: TelemetryDestinationCreateParams; returns BetaTelemetryDestination
client.beta().organization().telemetry_destinations().create(params).await
```